tau2's `--seed` flag is one that the eval-audit-and-sweep skill's tau2-bench reference (Anthropic's Picking the Right Model workshop) says not to pass. The value is forwarded to the LLM call, but Anthropic ignores it, so a "trial" in the sweep is simply an independent rerun. For choosing tasks, the reference favors `--task-ids ...` over `--num-tasks N`. The latter takes `tasks[:N]`, whereas listing IDs makes the task set explicit.